Backend changes are one case where Anthropic says cloud execution works especially well, since Claude Code can verify them through test-driven development. Bugfixes and routine, well-defined tasks are another, as are questions about how a project works and how its repositories are mapped. Anthropic gave this list for Claude Code on the web, since renamed cloud sessions, and described that web interface as a complement to a developer's existing Claude Code workflow.